**Five mistaken beliefs about finishing an eval in `/claude-api build-eval`**

`/claude-api build-eval` builds an eval for a Claude-powered app (inputs, a runner and a grader) and writes its output to `.claude/hillclimb/<flow>/`. These misreadings tend to appear at the end of the process.

**"Ignoring `traces/` is enough."** The recommended commit adds four `.gitignore` patterns: `**/traces/`, `report.html`, `state.json` and `trajectory/`. Together they keep both derived files and bulk output out of the repository.

**"The size of the flow directory is the size of the commit."** The runner and input files may be stored elsewhere, and they count as well. The comparison needs file counts and bytes for `.claude/hillclimb/<flow>/` with and without `traces/`, the folder of transcripts, plus those other files wherever they live.

**"The full report viewer can always be bundled."** The full viewer is `build-report.mjs` plus its `lib/` directory, roughly 1 MB, and it can go into a committed eval only when it is on disk. The lite builder, `build-report-lite.mjs`, is the smaller alternative at 15 KB.

**"Any model-related eval leads to `/claude-api migrate`."** The condition is narrower. `/claude-api migrate` is the follow-up when the eval was built for a move to a newer model and that move has not been made yet.

**"A finished eval always points onward to a new workflow."** That holds only when eval building was the starting point. If `/claude-api migrate`, `hillclimb`, `cost-optimize` or `latency-optimize` led into it, the commit step is finished and work then resumes in that original workflow.